At a car-wash subscription business, the old service was renamed from `acme/api` to `acme/api-v1`, and a fresh repository now goes by `acme/api`. Claude should edit only the fresh one, yet sending that name alone produces an error.

The Bundle that grants Claude its access still holds the renamed repository. With Update Bundle Repositories in the Claude Tag API (beta, Claude Enterprise organizations only), a write access list of `["acme/api"]` returns `repository_renamed`, mapping `acme/api` to `acme/api-v1`. Sending `["acme/api-v1"]` changes nothing, and sending both names grants both repositories.

The switch takes two requests. The first names both:

```json
{"repositories": ["acme/api", "acme/api-v1"]}
```

The second drops the old service:

```json
{"repositories": ["acme/api"]}
```

Between the two requests, the Bundle grants write access to both repositories. Any other entries to keep belong in both bodies, because a sent list replaces the stored one.